**Glossary: terms in Datadog's account of Temper**

The definitions below follow their use in the July 21, 2026 claude.com article on Datadog and Claude Code.

**Machine tools.** These are the jigs, fixtures, gauges and mills of manufacturing. They turn out precise, repeatable parts that are assembled into larger machines such as engines and aircraft, and they made parts composable, inspectable and replaceable.

**Temper.** Sesh Nalla, Datadog's VP of engineering, describes it as the company's attempt at a universal machine tool for agentic systems, meaning the smallest kernel required for agents to build what they need in a safe and precise manner. "Temper is that machine tool for Datadog," he says.

**Mechanization.** Agents are doing more of the work.

**Industrialization.** Work becomes repeatable, verifiable, controllable and scalable. At Datadog this did not happen all at once.

**Courier, BitsEvolve and Helix.** These three Datadog projects formed the path to Temper. Each exposed the bottleneck for the one after it.

**Contracts.** Temper describes every capability with three: behavior, data contract and authorization.

**Behavior.** This contract covers states, transitions, preconditions and the safety properties that must hold.

**Data contract.** It names entity types, their properties and the actions each type supports, in machine-parseable form, which lets an agent discover the full API with no documentation.

**Authorization.** It is default-deny and uses scope-based approval.

**Pending decision.** This is the record of an authorization denial, which a human can approve and hot-load into the policy engine.